Which agent did what, in what order, and why can all be traced in the Claude Console when a task has been delegated among several agents in Claude Managed Agents. In such a task, the specialists share a filesystem, run in parallel, and feed into the lead agent's overall context. Persistent events, and the fact that each agent remembers its earlier work, allow the lead to check back in with the others partway through the workflow. This is how multiagent orchestration operates.